**Our org logged around 2,000 hours of code execution on the Claude API this month, with no web tools involved. What's the bill for that, and is there a case where it's zero?**

About $22.50 for the code execution time. Every organization receives 1,550 free hours per month, and time past that allowance is charged at $0.05/hour. Your 2,000 hours leave 450 billable hours, and 450 × $0.05 comes to $22.50.

There are two ways the charge is zero. One is staying within the 1,550 monthly hours. The other is using the code execution tool together with the web search or web fetch tools, in which case code execution is free. The hourly rate applies only when it is used without them.